The idle-break gate is the condition that tells a drain loop, the client loop reading a session's events, when to stop. For Claude Managed Agents (beta) sessions running an outcome (a rubric-graded goal), the gate is the same as usual:

```js
event.type === 'session.status_idle' && event.stop_reason?.type !== 'requires_action'
```

`span.outcome_evaluation_end`, the grader's per-iteration event, must not be the sole trigger for breaking. When its result is `needs_revision`, the session keeps running.